Anthropic puts Transcripts into a customer's Amazon S3 bucket through an IAM role that can't read them. In customer-owned storage for Enterprise Frontier Safeguards, which is in beta, that role writes under `transcripts/`, and it is allowed to list Transcript versions and delete them permanently. It can call `kms:GenerateDataKey` and `kms:Decrypt` with the bucket's KMS key. The role is `anthropic-efs-<RoleDigest>-transcripts`, with `RoleDigest` being the setup's own 20-character value.